**A pairing conversation: handing an older web shop to a Claude agent**

*Imani maintains a shop with a Ruby storefront, a PHP admin panel and a JavaScript build. Tomasz has already used cloud sandboxes, the Anthropic-hosted containers of Claude Managed Agents (beta).*

**Imani:** The storefront needs Ruby 3.2. Is that too old?

**Tomasz:** It is installed, and so is 3.1. Plain `ruby` runs 3.3, though, so your instructions have to ask for 3.2 explicitly. Defaults exist elsewhere as well: `node` is Node.js 22 with 24 also present, and `python3` is 3.11 with 3.10, 3.12 and 3.13 beside it.

**Imani:** We use Bundler, Composer and pnpm.

**Tomasz:** All three are there. Ruby has Bundler and RubyGems, PHP 8.3 has Composer, and Node.js has npm, Yarn, pnpm and Bun. Your Python helper scripts could use pip, uv or Poetry.

**Imani:** Orders live in PostgreSQL and carts in Redis. Can the tests just connect?

**Tomasz:** Not right away. You get the PostgreSQL 16 server with `psql` and the Redis 7 server with `redis-cli`, but both servers are stopped by default. The agent starts them first. SQLite comes through language bindings, Python's `sqlite3` module for example.

**Imani:** Our checkout tests use Playwright on three browsers.

**Tomasz:** Expect one. Playwright is pre-installed for Node.js and Python, and Chromium is the browser it drives. Firefox and WebKit are absent.

**Imani:** Our lockfile pins its own Playwright version.

**Tomasz:** Keep that version out of the sandbox run and use the pre-installed package. A different Playwright release would search for a browser build that is not present.